**Questions and answers for a Rystad subscriber considering Ask Data**

*What does Rystad Energy - Ask Data connect to?*
It connects Claude to Rystad Energy's databases, which take the form of data cubes. The plugin appears in the Claude marketplace, where its listing describes it as a way to extract data intelligence across all energy markets.

*Which datasets supply the numbers?*
They come from Rystad's proprietary datasets. UCube and PowerCube are named on the listing, together with other product cubes.

*How is a request phrased?*
Analytical questions are asked in plain language, and the numbers appear directly in a Claude conversation.

*Can the plugin modify a Rystad account?*
No. The connector is read-only. Its activity consists of running queries against the data that the user subscribes to, and it never changes anything in the user's Rystad account.

*What can be done once a query has returned results?*
The plugin lets Claude do three things with them inside the conversation: explain them, compare them and chart them.

*Which tools does the plugin give Claude?*
There are two, named `cube_search` and `get_cube_data`.

*Who is it suited to?*
Ask Data fits a Rystad subscriber who wants to pull figures from subscribed cubes into Claude and have them explained, compared or charted there. A task that requires changing something in a Rystad account falls outside what this read-only connector does.